**Telling an embedding call whether text is a query or a document**

A Retrieval Augmented Generation (RAG) system embeds two kinds of text: the documents in its knowledge base and the queries asked against them. An embedding request can declare which kind it is sending by passing either "document" or "query". The argument that carries this value is `input_type`. The Claude Cookbook RAG guide of July 2, 2024, which builds its pipeline on Voyage AI embeddings, recorded those two values in its evaluation.

```
input_type="document"
```